While filling in an application that a coding-assistant vendor requested, an engineer at a game studio adds the studio's AWS account. A question appears about how the account is used, and he is tempted to pick either option and fix it later.

He should find the right answer first. In the application for Enterprise Frontier Safeguards (EFS, in beta), the Verification Portal, Anthropic's site for applying to programs, can ask whether a linked cloud account is for internal use or customer use. Changing the answer afterward can take a support request.

Before linking each cloud account, the engineer checks with the people who know what it serves and compares their answer with Anthropic's definitions of internal use and customer use. He also keeps in mind that approval through a vendor covers only the company's internal use, which the application asks him to confirm.